**Organization-owned and member-owned Plugins in the Claude API: a comparison**

Plugins in a Claude organization live in plugin marketplaces of two kinds: the organization's own, and the personal marketplaces of its members. Some Claude API endpoints span both kinds, and others apply to one type of owner.

*Endpoints that show both.* List Plugins, `GET /v1/organizations/plugins`, returns the Plugins created under the organization, newest first, from either kind of marketplace. List Plugin Marketplaces, `GET /v1/organizations/plugin_marketplaces`, returns the marketplaces themselves, also newest first, with the organization's own alongside members' personal ones. A single marketplace is retrieved by ID with `GET /v1/organizations/plugin_marketplaces/{marketplace_id}`.

*Where they differ.* The two ownership types record their audience through different objects:

| | Organization-owned Plugin | Member-owned Plugin |
|---|---|---|
| Object | Installation settings | Shares |
| Meaning | Which members the Plugin is for | What the Plugin's owner has shared, and with whom |
| List endpoint | `GET /v1/organizations/plugins/{plugin_id}/installation_settings` | `GET /v1/organizations/plugins/{plugin_id}/shares` |
| Order | Most recently created first | Most recently granted first |

A share can go to every member of the organization, to an RBAC Group (a group of users in the Claude Enterprise tenant), or to one member.

*Downloads.* Download Plugin Version Archive, `GET /v1/organizations/plugins/{plugin_id}/versions/{version}/content`, delivers one version's `.zip` archive exactly as it was stored. For Plugins in members' personal plugin marketplaces, such downloads can be recorded on the Compliance API activity feed.